Two founders run a bookkeeping assistant from a single back end. They want customers to approve a connection to Claude Platform, but they would prefer to authenticate their server with a stored shared value and skip fetching a signed JWT from an identity provider.

Claude Platform OAuth, currently a beta service, permits this for a confidential client. Such a client can authenticate with a client secret as an alternative to a client assertion (the provider-signed JWT). In the body of a request to the pushed authorization request (PAR), token or revocation endpoint, `client_secret` replaces both `client_assertion_type` and `client_assertion`, while `client_id` remains:

```json
{
  "client_id": "YOUR_CLIENT_ID",
  "client_secret": "YOUR_CLIENT_SECRET"
}
```

The secret belongs in the body, because `auth.claude.com` rejects credentials in a query string and doesn't read an HTTP Basic `Authorization` header.